To learn a contracts team's workload, setup for the Commercial Counsel plugin asks roughly how many contracts arrive, what kinds (vendor, customer, licensing, partnerships), whose paper they are on, and how long they take from first draft to signature. It also asks whether negotiation is light (minor redlines off a template), heavy (multiple rounds, lawyers on both sides) or effectively clickthrough. A separate cluster gathers the company's name, entity type, team size and general counsel. Claude raises these conversationally, a cluster at a time, in Part 1 of the `cold-start-interview` skill of `commercial-legal` in Anthropic's repository anthropics/claude-for-legal.